Getting a connector into the Claude connector directory can be started from within Claude itself, since submissions to the directory can be made in-app. The capability came with Anthropic's Claude changelog entry of June 8, 2026, the same one that presented the connector dashboard in public beta. In the entry's words, "You can also submit connectors to the directory from inside Claude."